**Q: My team already runs Claude Code through the Console API and it works fine. What would Claude Enterprise actually change?**

The Claude Code your developers use stays the same. What changes is where governance lives. The Claude Console API gets developers started quickly, but each individual machine is left to govern itself. Claude Enterprise adds three kinds of central control:

- Identity and access run through the identity provider (IdP) you already have.
- Server-managed settings enforce tool, file and MCP (Model Context Protocol) policies on every client, with no mobile device management (MDM) needed.
- Spend caps cascade from the organization down to individual users.

These controls are meant for the security, IT and finance teams that have to run Claude Code at scale.